**Code review: a Linked billing handler that misuses the deprecated scope**

The Python change below comes from a product that uses Linked billing, a beta Claude Platform feature on the Claude API through which customers pay for their Claude usage in a product from their own Claude organization. The product's OAuth app was created before the `billing:attribution` scope existed, so it still has the deprecated scope `org:billing_attribution`.

```python
REQUESTED_SCOPES = "org:billing_attribution offline_access"

def after_code_exchange(customer, exchange_response):
    customer.own_token = exchange_response["access_token"]
```

**Comment on `REQUESTED_SCOPES`.** This value will fail. The deprecated scope has to travel by itself. A pushed authorization request that pairs `org:billing_attribution` with `offline_access`, as this one does, or with `billing:attribution`, gets `invalid_scope`. Either request the deprecated scope alone, or request `billing:attribution offline_access` once the app has those permissions turned on.

**Comment on `customer.own_token`.** Suppose the constant is reduced to the deprecated scope alone. The assignment is then wrong. The code exchange does return an `access_token` in that case, so the line would run, but the value is not a customer's own access token. It must not be stored or used as one.

**Comment on the billing path.** Someone who approved nothing but `org:billing_attribution` has no token of their own. The only way to bill that customer is as the operator service account, the identity that the product's back end authenticates as. Any code that later reads `own_token` to bill such a customer should be removed.

**Requested change.** If the aim is per-customer tokens, the constant should become:

```python
REQUESTED_SCOPES = "billing:attribution offline_access"
```

Before that ships, an admin must turn on `billing:attribution` under **Billing** and **Offline access** on the app's **Permissions** tab, and confirm that the app has a default workspace.